**I'm about to seed a Managed Agents session with a big pile of files plus a couple of outcomes. What limits will I run into?**

The second outcome is already a problem. When you create a Claude Managed Agents session with `initial_events`, the events sent at creation, these requests are rejected:

- More than one `user.define_outcome` event returns 400.
- A `user.define_outcome` event without a `rubric` returns 400.
- More than 100 file-sourced `document` content blocks returns 400. The count covers the whole list, so spreading the documents over several messages doesn't avoid it.
- A request body over 32 MB returns 413.

A failing event rejects the entire request, and no session is created.